A language-learning startup is choosing a model for its conversation partner, which reuses a long lesson plan in every turn. The finance spreadsheet has a single cell labeled "reuse discount" that applies to all candidates, and the totals favor whichever model that cell was copied from.

On Claude Platform, reading from the prompt cache is priced as a share of the base input price, and the share depends on the model:

- 5%: Claude Sonnet 5.6, Claude Sonnet 5.5, Claude Opus 5.6, Claude Opus 5.5
- 2.5%: Claude Fable 5.2, Claude Fable 5.1, Claude Mythos 5.2, Claude Mythos 5.1
- 10%: other models

The spreadsheet needs one rate per row. Per million tokens read, Claude Sonnet 5.6 costs $0.10 (5% of $2), Claude Opus 5.6 costs $0.20 (5% of $4), and Claude Fable 5.2 also costs $0.20 (2.5% of $8).